**Q: I've built OAuth flows before, but not inside Zoom. I assume the Zoom Apps SDK's `onAuthorized` event hands the tokens straight to my frontend?**

It doesn't. In the Guest Mode example from the Zoom plugin in Anthropic's knowledge-work-plugins repository, the `onAuthorized` event, which signals successful authorization, carries `code` and `state`. The app POSTs both as JSON to its own backend, which exchanges the code for tokens. The sample route is `/api/auth/token`. After that request, the example upgrades the UI to full access with `showFullApp()`, its own UI function:

```javascript
zoomSdk.addEventListener('onAuthorized', async (event) => {
  const { code, state } = event;

  await fetch('/api/auth/token', {
    method: 'POST',
    headers: { 'Content-Type': 'application/json' },
    body: JSON.stringify({ code, state })
  });

  showFullApp();
});
```